A real estate agent requested eight listing graphics. When she reads the chat reply, every preview is a gray box labeled "Show Image", although the designs were generated moments ago.

The gotchas file of the canva-creator skill, part of Anthropic's small-business plugin, explains one cause. Canva's autofill response returns thumbnail URLs from `design.canva.ai`, its content delivery network (CDN). These links are short-lived and authenticated, and they expire within minutes. An embed like this one breaks by the time the message is shown:

```
![Hero 1](https://design.canva.ai/xxx)
```

For that reason the skill tells Claude never to re-embed `design.canva.ai` URLs. Claude can let the native Cowork carousel render the tool result, or embed a permanent export URL from `POST /exports` instead.